# Worked example: Claude Desktop, LiteLLM, and Entra ID from start to test

An administrator runs LiteLLM at `https://llm-gateway.example.corp` and wants Claude Desktop users to sign in with their Microsoft Entra ID accounts. Her deployment already has what this setup requires of LiteLLM: an Enterprise license, a database, and a master key.

She starts in the Microsoft Entra admin center under **Identity > Applications > App registrations > New registration**, selects **Accounts in this organizational directory only**, and registers the app. The overview page gives her the Application (client) ID and the Directory (tenant) ID. She adds the redirect URI `http://127.0.0.1/callback` on the **Mobile and desktop applications** platform, and she creates no client secret and adds no API permissions, since neither is needed.

Next she merges this into LiteLLM's `config.yaml`, substituting her two IDs:

```yaml
environment_variables:
  JWT_PUBLIC_KEY_URL: https://login.microsoftonline.com/YOUR_TENANT_ID/discovery/v2.0/keys
  JWT_AUDIENCE: YOUR_CLIENT_ID
  JWT_ISSUER: https://login.microsoftonline.com/YOUR_TENANT_ID/v2.0

general_settings:
  enable_jwt_auth: true
  litellm_jwtauth:
    user_id_jwt_field: oid
    enforce_rbac: true
```

She creates a LiteLLM user record for each person, with their `oid` value as the user ID.

In Claude Desktop she opens **Developer > Configure Third-Party Inference…**. In the **Connection** section she picks **Gateway** for **Inference provider** and **Interactive sign-in** for **Credential kind**, then fills in the fields:

| Field | Value |
|---|---|
| Gateway base URL | `https://llm-gateway.example.corp` |
| Client ID | `YOUR_CLIENT_ID` |
| Issuer URL | `https://login.microsoftonline.com/YOUR_TENANT_ID/v2.0` |
| Scopes | empty, for the default |
| Redirect port | empty |

The last four rows belong to **Gateway SSO IdP (OIDC)**. The base URL has no `/v1` suffix because the app adds `/v1/messages`. She then clicks **Test connection**, which can open her browser for the sign-in.